Breaking changes are not limited to major version bumps while a library is in beta, and that applies to calling the Claude API from Rust today. Any minor release numbered below 1.0 may change something that existing code relies on. On the toolchain side, the oldest accepted compiler is Rust 1.94.1, and newer versions qualify too. Both rules belong to the Anthropic Rust SDK, Anthropic's async, typed client library.